Two proposed call times per lead, each an open 30-minute window within the next two business days, are what an owner receives after accepting an offer of call slots. Windows with an existing Calendar event within ±15 minutes are avoided. The proposals become events only with the owner's explicit approval. Without access to Calendar, Claude is told not to make up times and to ask the owner for two or three windows they can offer. This scheduling step closes the workflow of lead-triage, a skill in Anthropic's small-business plugin.